# Span kinds `CLIENT`, `SERVER` and `INTERNAL` in Claude tracing

`CLIENT`, `SERVER` and `INTERNAL` are the OpenTelemetry span kinds that appear on spans from the Anthropic SDK and the Claude API.

- `SERVER` marks the Claude API's span for a request.
- `CLIENT` marks the Anthropic SDK's span for a request. The Claude API also uses it on an MCP client span, where MCP is the Model Context Protocol.
- `INTERNAL` is the kind on every other span, from either the SDK or the API.